**Locating the finished report in S3**

Beatriz, an analyst who scripts her own tools, needs the report an agent wrote for a closed claim. So far she has browsed S3 buckets folder by folder until a name looked right.

The session object returned when a Managed Agents session on Amazon Bedrock is archived (beta Archive Session endpoint) has a `resources` array. Anthropic's example holds one entry of type `s3_mount`:

```json
{
  "id": "sesrsc_011CZkZB2nPq8yVxKdE4wQ1b",
  "created_at": "2026-03-15T10:00:00Z",
  "description": "The finished claim report",
  "instructions": null,
  "is_output": true,
  "mount_as": "read_write",
  "mount_path": "/mnt/outputs",
  "region": "us-east-1",
  "s3_uri": "s3://acme-agents/outputs/sesn_011CZkZAtmR3yMPDzynEDxu7/",
  "type": "s3_mount",
  "updated_at": "2026-03-15T10:00:00Z"
}
```

The entry pairs an S3 location (`s3_uri` and `region`) with a `mount_path`, and `mount_as` is `read_write` here. Beatriz looks for the `s3_mount` entry whose `is_output` is `true`, confirms it by its `description`, and takes the `s3_uri` from there.